**If I've read it right, the Commercial Legal plugin can post upcoming contract renewals to a channel every week. Is that true, and where is the channel set?**

You've read it correctly. The renewal-watcher agent in the Commercial Legal plugin for Claude is a scheduled agent. It checks the renewal register and posts what is coming up. Weekly is its default schedule. The destination for the posts is the channel named in this file:

```
~/.claude/plugins/config/claude-for-legal/commercial-legal/CLAUDE.md
```

The same `CLAUDE.md` file also holds the escalation matrix that the plugin's escalation-flagger component follows when it routes contract issues to approvers.